With twelve exports to review and a meeting coming up, a quality manager asks herself why she cannot simply glance at one big table. The `onboarding` skill of the Claude for Manufacturing plugin tells Claude to put export files to the user one at a time, for example: *"`mes_downtime.csv` looks like downtime events from the MES — asset, start, end, minutes, reason code. Is that right?"* A single table headed "confirm or correct each line" is ruled out because it gets one "looks fine", which confirms none of the files. A file's identity is recorded only once that file was confirmed; the rest stay inferred, are marked unconfirmed, and go on the gaps list of missing items. If she asks to confirm the remainder in one go, Claude shows the remaining list and takes that yes, since she has now seen it.